# Code Review: Provisioning a Sandbox Image for Memory Stores

This pull request prepares the Linux image for a Claude Managed Agents self-hosted environment (beta on the Claude API) that starts one sandbox per session. Sessions attach a memory store named "User Preferences". A worker process inside the sandbox downloads the store and syncs changes back. The submitted provisioning lines:

```bash
sudo mkdir -p /mnt/memory/user-preferences
sudo chown "$USER" /mnt/memory/user-preferences
```

The description adds: "I'll also bind-mount the memory directories to the host so nothing gets lost."

**Blocking: the store directory must not be pre-created.** `/mnt/memory/user-preferences` is the store's `mount_path` (spelled `mountPath` in Java and PHP, `MountPath` in C# and Go). The worker makes that directory when it claims a session and deletes it when it is done with the session. Finding anything already there, an empty folder included, makes the worker fail the work item. As written, every session using this store would fail.

**Blocking: ownership is on the wrong level.** The worker's user needs write access to the parent, `/mnt/memory`, before the worker starts. In the sandbox-per-session pattern, a writable `/mnt/memory` is what the image has to provide. Replace both lines with:

```bash
sudo mkdir -p /mnt/memory && sudo chown "$USER" /mnt/memory
```

Check that the owner ends up being the account the worker runs as. Note too that this line can't be reused on macOS hosts, which follow their own procedure.

**Suggestion: drop the bind mount.** The lasting copy of each memory lives in the memory store itself, so mapping these directories to the host is unnecessary.